**`federation.rules.workspaces.remove` (Anthropic TypeScript SDK, beta)**

`client.beta.organization.federation.rules.workspaces.remove` takes a workspace off a federation rule. The beta method sends DELETE /v1/organizations/federation_rules/{federation_rule_id}/workspaces/{workspace_id} and returns a `WorkspaceRemoveResponse`. Its first argument is `workspaceID`, followed by a parameters object. This differs from `list` and `add` on the same resource, which both begin with `federationRuleID`.

```ts
client.beta.organization.federation.rules.workspaces.remove(workspaceID, { ...params });
client.beta.organization.federation.rules.workspaces.add(federationRuleID, { ...params });
```